With async tools, a beta feature of Claude Managed Agents on select models, the job of waiting for a tool's result moves from the agent to a script. A script is a short piece of code that the agent writes to call its tools. An ordinary tool call leaves the agent held up until the result arrives. Because the script waits in its place, the agent is free to do other work and answer your messages while the tool runs.